**Where the default model comes from without a model list**

A Claude Desktop on 3P (third-party) deployment that uses the Claude API, also on AWS or Google Cloud, and has no `inferenceModels` list still has a default model. Anthropic's model catalog names it. The fetched catalog does this normally, and the app's bundled copy takes over when the key `modelCatalogEnabled` (since version 2.110.0) is switched off. The set of models available to people is a separate matter, because the catalog neither adds models to it nor removes any.